**Reacting to specific moments in a session**

Grace, a platform engineer, keeps a sticky note: post to the team chat when a Claude Code session ends, and run the formatter after edits. She often forgets both.

Hooks are built for this. A hook runs a script, HTTP request, MCP tool call, prompt, or subagent when Claude Code reaches a lifecycle event. Hooks run on trigger, at events such as:

- tool execution
- session boundaries
- prompt submission
- permission requests
- compaction

Named examples include `PostToolUse` and `SessionStart`. Grace's formatter belongs on a tool execution event such as `PostToolUse`, and her chat message belongs on the session boundary where the session ends. A hook fires on its event without Claude deciding whether to run it.